**Do I need a buffer to concatenate chunks of the compaction summary, like I do for streamed text?**

No concatenation is required. With threshold compaction on the Claude Messages API (beta `compact-2026-01-12`, edit `compact_20260112`), the `compaction` block that holds the summary of older context streams differently from text blocks. You receive three events for it, in order:

1. `content_block_start`
2. a single `content_block_delta` containing the complete summary
3. `content_block_stop`

There is no intermediate streaming between the start and that one delta, so the summary never shows up in partial pieces. Read the delta once and you have the full text of the summary.